A podcast network's show-notes generator is a C# worker that restarts several times a day. Its startup routine calls `client.Beta.Agents.Create` and `client.Beta.Environments.Create`, so every restart produces another copy of the same assistant, with a new ID.

Agents in Claude Managed Agents (beta) are persistent. The intended lifecycle is to create an agent once and refer to it by ID from then on. The recommended route keeps agent and environment definitions in version-controlled files synced with `ant apply`. Where they must be created in code, the creation calls go into a setup step that stores the resulting IDs, and the worker only reads them:

```csharp
// agentId and environmentId were saved by the setup step
var session = await client.Beta.Sessions.Create(new()
{
    Agent = agentId,
    EnvironmentID = environmentId,
});
```

Each episode then gets a new session, while the agent and environment stay the same across restarts.